**`Definition` on a C# `BetaRunnableTool`**

`Definition` is a `BetaTool` with `Name`, `Description` and `InputSchema`, and in Anthropic's C# pattern for the tool runner (a beta Claude SDK helper that executes tool calls) its schema is handwritten. Each parameter is an entry in `Properties`, a `Dictionary<string, JsonElement>`, and mandatory parameters appear in `Required`.

```csharp
Definition = new BetaTool
{
    Name = "calculate_sum",
    Description = "Add two numbers together.",
    InputSchema = new InputSchema
    {
        Properties = new Dictionary<string, JsonElement>
        {
            ["a"] = JsonSerializer.SerializeToElement(new { type = "number" }),
            ["b"] = JsonSerializer.SerializeToElement(new { type = "number" }),
        },
        Required = ["a", "b"],
    },
},
```